**Q: When I weight debt and equity for the discount rate, I always use the company's present mix. Does Anthropic's initiating-coverage skill do the same?**

Not always. Its valuation reference, in the equity-research plugin of Anthropic's financial-services repository, says to use the target capital structure rather than the current one if the two are significantly different. The discount rate is the weighted average cost of capital (WACC):

```
WACC = (E/V × Cost of Equity) + (D/V × Cost of Debt × (1 - Tax Rate))
```

E/V is the market value of equity divided by total value, and D/V is the market value of debt divided by total value. Only the cost of debt is multiplied by (1 - Tax Rate).